Project ID filters in the Claude Enterprise Analytics API each accept one type of ID. On `/v1/organizations/analytics/projects`, which reports the new projects experience, the `project_id` filter takes `chan_` IDs only, although the endpoint otherwise shares its query parameters with the classic project usage endpoint. The project filter on user activity works the other way around: it takes classic project IDs only, and passing an ID that starts with `chan_` returns a 400 error.